After five prompt revisions to a Claude-based bedtime story app, the founder keeps the verdict in a sticky note: which version won, on which measure, and with what scores. She wants that verdict inside the eval report.

The hillclimb `state.json` file has an optional `summary` object for it, with six fields that are each optional too:

```ts
summary?: {
  narrative?:       string,  // markdown
  best_variant?:    string,  // variant id
  headline_metric?: string,  // metric id
  test?:  SplitScore,
  val?:   SplitScore,
  train?: SplitScore,
}
```

`best_variant` takes the `id` of an entry in `variants`, such as `"v3"`, and not its label. `headline_metric` takes the `id` of the metric over which the scores were computed. `test`, `val` and `train` each hold a `SplitScore`, the score for one split of the eval set. The renderer hides any of them that she leaves out.